Which misconception to watch for, and what conferring move to make with students, are kept out of the tier table's cells and out of ordinary paragraphs in a differentiated science plan. They are capped at two sentences for each level (Below, At, Above) and written for the tiers that need them. Anthropic's `k12-lesson-differentiation` skill places them after the table of a tiered activity phase, in a single note-style `callout` block.